`mcp_servers[].url` and `otlp_endpoint` each need CORS set in their own place for the Claude Office add-in, which fetches from a browser. For an MCP server URL, CORS lives on the MCP server itself. The claude-for-msft-365-install bootstrap guide says public servers such as Linear and Atlassian already allow it, and internal ones almost certainly don't until the admin adds it. For `otlp_endpoint`, the setting is `cors.allowed_origins` on the OTEL collector's OTLP/HTTP receiver, because most collectors default to same-origin only.